**My team writes code in a few different languages, and I heard Codetenet is built around one particular language. Is that true, and what does it actually cover?**

That isn't how it is described. The Claude marketplace listing for Codetenet, a plugin from Kasadara Technology Solutions, calls it "a comprehensive, language-agnostic software engineering skill", meaning it is not tied to a single programming language. According to the listing, it guides AI coding agents through eight areas: architecture, implementation, debugging, refactoring, security, performance, testing and code reviews. The basis it names for that guidance is established engineering principles and laws. These descriptions are the listing's own claims about what the plugin does.